Something feels off to Kwame, a student working in WSL2. He turned on Bash sandboxing in Claude Code, yet a test command that should have been blocked from writing to his home folder went through. He starts guessing at causes and rereading his settings file line by line.

There is a quicker way to find out. When the sandbox fails its startup check, Claude Code runs Claude's commands unsandboxed by default, and the `/status` command reports it. Kwame types `/status` and looks for a line reading **Sandbox not running**, which also gives the reason for the failure. One thing that fails the check is bubblewrap not being installed.

That line appears only in Claude Code v2.1.327 or later. On an older version, its absence from `/status` says nothing about whether the sandbox started.